**Q: How does the privilege-log-review skill categorize the entries on a privilege log?**

The privilege-log-review skill, part of the litigation-legal plugin in Anthropic's claude-for-legal repository, places every entry in one of three states. Confidently privileged entries get a ✅, keep their privilege designation and carry no flag. Uncertain entries get ✅ + ⚠️, which means the designation stays and the entry is flagged for an attorney to decide. Confidently not privileged entries get a ❌: the skill recommends removing the designation and records its assessment, but leaves the removal to the attorney. The point of the sorting is to clear the two obvious groups so that attorney time goes to the entries that need thought. It is a first pass, and an attorney reviews every flag.